The owner of a small café is making a three-segment promo and needs every clip to look as if it was shot in the same room. In the QuickDesign skill's guidance for multi-segment videos, location continuity is the job of the "setting pin", a line of fixed form placed at the end of each segment's prompt:

```
"in the same exact setting throughout — <specific scene tokens>"
```

The placeholder is replaced with specific words that describe the scene. For the café, the line might read:

```
"in the same exact setting throughout — brick wall, brass espresso machine, window seat"
```

The pin covers location. Under the same guidance, the reference image locks identity, wardrobe, location aesthetic and lighting feel, while each segment's action description covers the state of props and accessories.